Agent Proxy, the proxy that applies Claude Tag domain entries (allow and block rules), follows an order of precedence in environments that Anthropic hosts. It checks four levels and stops at the first one holding a domain entry or Bundle credential that matches the request:

1. Bundles attached to the Slack channel, including by a claude.ai rule that applies a Bundle in many channels.
2. Bundles attached to the channel's workspace.
3. Bundles attached to the Slack defaults, which cover every workspace.
4. Bundles attached more widely, such as to the organization.

The Claude Tag API for these entries is in beta, for Claude Enterprise organizations only.